**I was told owners can never be signed out through the Claude API. True?**

That holds only for the primary owner. The Sign Out User endpoint (`POST /v1/organizations/users/{user_id}/sign_out`, in beta for Claude Enterprise organizations) returns `403` with `cannot_sign_out_owner` when the member is an owner or has owner permissions and the particular API key or token you used cannot sign them out.

In a Claude Enterprise organization, an API key with the `write:members` scope can sign out such a member. The primary owner is the exception: no API key or token can sign that person out, and the attempt returns `400` with `cannot_sign_out_primary_owner`. A request aimed at the user the key itself belongs to is also refused.